After a user trashed the wrong chat and asked for it back, Nadia realized that her app's delete button removed the conversation file from disk, leaving nothing to restore.

A soft delete solves this with the Claude Agent SDK for Python (`claude-agent-sdk` v0.1.51 or newer). Instead of removing the transcript, the button calls `tag_session()` with the tag `"__hidden"`, and the data stays recoverable. The app has to do the hiding: `list_sessions()` still returns these sessions, so the list view must skip them.

```python
from claude_agent_sdk import list_sessions, tag_session

def soft_delete(session_id: str, directory: str) -> None:
    tag_session(session_id, "__hidden", directory=directory)

def visible_sessions(directory: str):
    results = []
    for s in list_sessions(directory=directory):
        if s.tag == "__hidden":
            continue
        results.append(s)
    return results
```

To restore a conversation, she clears the tag with `tag_session(session_id, None, directory=directory)`, and it passes the filter again.